**Q: I remember that sending something other than a tool result wipes cached thinking and breaks Claude's prompt cache. Still true?**

Only on some models. When a request with thinking receives content other than tool results, the outcome depends on whether the model preserves thinking blocks by default.

These do, so the cache stays valid: Claude Opus 4.5 and later Opus models, Claude Sonnet 4.6 and later Sonnet models, Claude Haiku 5.5, and all Claude Fable and Claude Mythos models.

On other models, such as Claude Haiku 4.5, what you remember applies. Every previously cached thinking block is stripped from context, and the messages following those blocks are removed from the cache. Even then, the damage is confined to messages, as the tools and system caches remain valid.